With limited time before a review meeting, a clinical development lead wants to know which assumptions matter most, where each came from, and how far each moves the answer.

Three fields in `parameter_metadata.json` address this, as specified by the sim_finalize prompt of the Clinical Trial Forecast skill in anthropics/life-sciences. `is_key` is true for the 8-15 parameters that move PTS, the simulation's probability-of-success figure, the most or that embody the main judgement calls. `evidence` lists 1-6 objects of this shape:

```
{source, finding, citation}
```

They are taken from the `basis`/`sources` of `params.json`, with citation strings copied exactly as they appear there. `sensitivity` gives PTS with the parameter at its 10th and 90th percentile, taken from the tornado in `results.json` where available; otherwise it is null.